**Q: We blocked all desktop extensions for our Enterprise org, but an employee signed in to Claude Desktop with a personal account on a work laptop and extensions still ran. Is that a bug?**

That is how the setting works. **Block all desktop extensions** (Enterprise plans, beta, Claude Desktop 4.29.0 or later) follows the account, not the machine, so a person who signs in with a personal account on the same computer isn't blocked. Covering every account on a computer takes a device key, a setting that your device management tool installs and that applies whichever account signs in. Have your IT administrator set `isDesktopExtensionEnabled` to `false` on that laptop. Installed extensions then stop loading, and new ones can't be installed.